**Q: Format for `sandbox.ignoreViolations` in Claude Code? And where can it go?**

It's an object. Each key is a substring that Claude Code matches against the command, and the key `*` matches all commands. Each value is an array of substrings of the violations to ignore for that command, which are usually filesystem paths. This example suppresses reports about `/etc/hosts` for every command:

```json
{
  "sandbox": {
    "ignoreViolations": {
      "*": ["/etc/hosts"]
    }
  }
}
```

The key is unset by default, so all violations get reported. You can place it in user, project, local, or managed settings, although project and local settings are subject to limits. Ignored accesses remain blocked; only their reports disappear.